# Decision Guide: When to Lock Down a Bot in the Telegram Plugin for Claude Code

Two direct-message (DM) policies figure in the `/telegram:configure` skill of Anthropic's Telegram plugin (claude-plugins-official repository). Under `pairing`, a person DMs the bot, the bot answers with a code, and the user approves that person in Claude Code with `/telegram:access pair <code>`. The other policy, `allowlist`, is the locked state, built on a defined list of allowed senders.

The skill treats `allowlist` with a defined list as the goal of every setup. It describes `pairing` as a temporary way to capture Telegram user IDs that are not yet known, to be switched off once those IDs are in. Claude is told to show the allowlist, ask "Is that everyone who should reach you through this bot?" and proceed by case:

- **Everyone is listed and the policy is still `pairing`.** Claude offers, without waiting to be asked, to run `/telegram:access policy allowlist` so that nobody else can trigger pairing codes.
- **People are missing.** Each one DMs the bot and is paired first. The user runs the skill again once everyone is in, and the lockdown follows.
- **The allowlist is empty and the user has not paired yet.** The user DMs the bot to capture their own ID before adding anyone else.
- **The policy is already `allowlist`.** Claude confirms that this is the locked state. A new person can supply their numeric Telegram ID, obtained by messaging @userinfobot. Alternatively, the user briefly runs `/telegram:access policy pairing`, the person DMs the bot, the user pairs them, and the policy is flipped back.

Two rules hold in every case: Claude must never frame `pairing` as the correct long-term choice, and it must not skip the lockdown offer.